**What AWS recommends for root users, IAM users and IAM federation**

Three kinds of AWS account access share one recommendation from AWS: the root user, an IAM user, and federation with IAM. For any of them, the advised way to get credentials, which Claude Code can then use on Amazon Bedrock, is a browser sign-in that issues temporary credentials. The method is signing in with AWS Management Console credentials. Accounts accessed through IAM Identity Center use an SSO profile instead.